A versioned `type` plus a `name` is what declares a server tool such as web fetch in a Claude API request. A user-defined client tool is described by `name`, `description` and `input_schema` instead. One `tools` array can carry both, as in this Python list:

```python
tools = [
    {"type": "web_fetch_20250910", "name": "web_fetch", "max_uses": 5},
    {
        "name": "run_command",
        "description": "Run a shell command on this computer and return its output.",
        "input_schema": {
            "type": "object",
            "properties": {
                "command": {"type": "string", "description": "The command to run"}
            },
            "required": ["command"],
        },
    },
]
```